**Say our plan covers five machines and only four turn up in the data. My understanding is that the Claude for Manufacturing morning report averages the four and flags the fifth. Have I got that right?**

Yes. When an asset in the production plan is missing from the OEE (overall equipment effectiveness) data, the daily-production-report skill tells Claude to do three things: name the asset as not reported, exclude it from the plant average, and say that it was excluded.

In your case the average would be calculated from the four machines with data, and the report would name the fifth as unreported and state that it was left out. The skill's OEE reference gives the reason: a missing asset is not a 0% asset, and counting it as one would pull the average down.